"Who has the new secret?" is a recurring message in the chat of a four-person team building a chess-coaching product on the Claude API. Developers copy keys to their laptops, into the CI pipeline, and toward a Mac app still in progress.

Three authentication methods remove that chore. CLI sign-in, Workload Identity Federation, and App Attest each give code a short-lived access token for one workspace in the organization. Unlike a Developer API key, they leave no key to create, copy, or rotate.

The team maps them by location. Laptops use CLI sign-in with `ant auth login`. The CI pipeline uses Workload Identity Federation, provided it has an identity provider, a service that gives the workload a signed token. The macOS app uses App Attest. A Developer API key remains the choice for a server with no identity provider or a tool that asks for a key.